**Q: I'm drafting team conventions for constructing the Claude client in Java. What are the options, and when does each apply?**

The Anthropic Java SDK gives you three setups:

```java
// 1. Default
AnthropicClient client = AnthropicOkHttpClient.fromEnv();

// 2. Specific key injected
AnthropicClient client = AnthropicOkHttpClient.builder()
    .apiKey("your-api-key")
    .build();

// 3. Key not scoped to one workspace
AnthropicClient client = AnthropicOkHttpClient.builder()
    .fromEnv()
    .putHeader("anthropic-workspace-id", "wrkspc_...")
    .build();
```

Make the first your standard. It resolves credentials from the environment and is the preferred choice for local development, because no key gets hardcoded. Reserve the second for cases where you must inject a particular key. The third suits a key that isn't scoped to a single workspace: credentials still come from the environment, and the `anthropic-workspace-id` header names the workspace.